A small agency maintains a museum's ticketing site with a Claude Fable 5.1 coding agent, and its lead prefers to keep beta headers out of production. The agent still tends to open independent files one turn at a time, so she needs somewhere to put a batching reminder.

The beta route is a turn-scoped system message, a `role: "system"` entry with `clear_at: "next_user_message"`, which requires the header `mid-conversation-system-clear-at-2026-08-21`. Without that beta, the sentence goes inside the user message that returns the tool output, as a text block positioned after the `tool_result` blocks:

```python
messages.append(
    {
        "role": "user",
        "content": tool_results
        + [
            {
                "type": "text",
                "text": "First privately list what you need next; then request every item that doesn't depend on another's result in this one response.",
            }
        ],
    }
)
```

Here `tool_results` is the Python list of `tool_result` blocks for the current turn.